How can a drone-survey company be sure that a flight booking was cleared by a pilot, and not by code the agent ran? Bookings go through a custom tool (a function the Python client executes) on Claude Managed Agents (beta), and a script can approve its own call by sending a `user.tool_confirmation` event.

There are two defenses. The first is to deny scripts any access to API keys, Claude API access tokens and a self-hosted worker's cloud credentials. If that can't be arranged, use the second: record the pilot's answer before sending it, and run a call whose `evaluated_permission` is `ask` only if the record allows it.

```python
approved = await approved_by_user(call.name, call.input)
record_answer(call.id, approved)  # your own storage, written first
await send(
    {
        "type": "user.tool_confirmation",
        "tool_use_id": call.id,
        "result": "allow" if approved else "deny",
    }
)
```

Here `approved_by_user` and `record_answer` are your functions, and `send` posts one event to the session.